A birdwatching app's C# service estimates what its sightings-research agent costs on the web. The draft formula charges for every lookup and for every page opened, and the developer wants to check it against real counts.

In Claude Managed Agents (beta), the `session.usage` event holds those counts under `server_tool_use` (`ServerToolUse` in C#). Searches appear as `web_search_requests`, written `WebSearchRequests` in C# and Go and `webSearchRequests` in Java and PHP. They are priced per request into list cost, the session's total at public list rates, at $10 USD per 1,000 searches. Fetches appear as `web_fetch_requests`, written `WebFetchRequests` in C# and Go and `webFetchRequests` in Java and PHP. That field reads `0`, because web fetch requests carry no per-request charge and are not metered. The formula should keep the search term and drop the per-page fee, and the zero does not indicate how many pages were opened.